"How did our spring enrollment ads actually do, and what should we change?" The director of a language school puts this question to Ingrid, who looks after its advertising, and Ingrid wants an answer grounded in figures.

She can turn to `campaign-review`, which is part of the AdWhispr Ads & Marketing Agent plugin in the Claude marketplace. As its listing describes it, `campaign-review` reviews, manages and optimizes the user's own ad campaigns, and it works in a set order. Real performance numbers come first. After them come the changes that follow from those numbers, and the listing names four kinds: budget, pause, resume and targeting. For Ingrid, both halves of the director's question are covered, since the figures show how the spring campaigns did and the four kinds of change address what to do next.